A 56% decline in alert volume was recorded in the retail science Slack channel at Carvana, the online car retailer, according to Anthropic's case study of the company. The explanation offered is that teams dealt with recurring root causes and no longer kept clearing the same alerts again and again. The help in doing so came from Claude Tag, the Slack-based AI agent Carvana had adopted.